**Decision Guide: Which Snyk Security Scan Fits the Question?**

According to the listing for the Snyk Security plugin in the Claude marketplace, Snyk MCP lets AI assistants run security scans on code, dependencies, infrastructure and containers. The listing presents this as a way to bring Snyk's security capabilities into AI-assisted development and to identify and fix vulnerabilities proactively while code is being generated and reviewed. Each of those four targets has a matching scanning type, so the choice starts with the thing under examination.

**Is the concern source code?** Static Application Security Testing, or SAST, is the match. It analyzes source code for security vulnerabilities.

**Is the concern an open source dependency?** Software Composition Analysis, or SCA, applies here. Its job is to detect vulnerabilities in open source dependencies.

**Is the concern how cloud infrastructure is configured?** Infrastructure as Code scanning, abbreviated IaC, finds security misconfigurations in cloud infrastructure.

**Is the concern a container image?** Container Security is the relevant type, since it scans container images for vulnerabilities.

A project can raise more than one of these questions. A developer reviewing an application that has its own source code, uses open source dependencies and is packaged as a container image would have reason to consider SAST, SCA and Container Security together.

Not every tool in the plugin is a scanner. Of the eleven tools listed, five sit outside the scanning and bill-of-materials group: `snyk_version`, `snyk_auth`, `snyk_logout`, `snyk_trust` and `snyk_send_feedback`.